**An Office agent turn in PowerPoint blew up. Where in the trace do I find what went wrong?**

Open the root `agent.query` span for that turn in your custom OpenTelemetry collector and check two attributes that are present on failure. `error.name` holds the exception class name, which tells you what kind of error occurred. `agent.query_phase` records the phase at which the query failed, which tells you where in the turn it stopped. To narrow the search to PowerPoint, filter on `agent.surface` equal to `slide`, then look for `agent.query` spans that have an `error.name` attribute.